**`ANTHROPIC_DEFAULT_FABLE_MODEL_NAME` and `ANTHROPIC_DEFAULT_FABLE_MODEL_DESCRIPTION`**

`ANTHROPIC_DEFAULT_FABLE_MODEL_NAME` sets the display name for the pinned Fable model in Claude Code's `/model` picker. When it is unset, the row shows the model's name if Claude Code recognizes the pinned ID, and the pinned ID otherwise. `ANTHROPIC_DEFAULT_FABLE_MODEL_DESCRIPTION` sets that row's description; without it, a default description that begins `Custom Fable model` appears.

```bash
export ANTHROPIC_DEFAULT_FABLE_MODEL_NAME="Team Fable"
export ANTHROPIC_DEFAULT_FABLE_MODEL_DESCRIPTION="Our pinned Fable model"
```